Nadia, an immunologist, has browsed lists of AI tests and cannot tell which one has anything to do with her research. She has been guessing from the names.

The lesson "Learn what a benchmark is" in the Claude Academy course AI Fluency for Scientists (beta) gives her a direct method. A benchmark is a standard test for AI models. Learners go to their course chat and ask Claude:

```
Which public AI benchmark is closest to my work? Give me the link. Tell me what it tests, describe one task without copying it, and list the parts of my work that it does not test.
```

The last request matters because a score only tells you about what the benchmark tests. The list shows Nadia where even the closest benchmark is silent.